**Q: I've defined a Claude Code subagent that runs in its own worktree. Do I need to script something to launch a bunch of them in parallel?**

No script is needed; ask in plain language. Suppose your agent file has worktree isolation in its frontmatter:

```
# .claude/agents/worktree-worker.md
---
name: worktree-worker
model: haiku
isolation: worktree
---
```

With that defined, you can prompt Claude Code naturally, for example: "Migrate all sync IO to async. Batch the changes and launch 10 parallel agents with worktree isolation. Each agent should test its changes end to end, then put up a PR." That prompt states the task, how many agents to launch, the isolation, and what each agent must do at the end.